At an architecture firm, Deepak is importing department names from a spreadsheet into the list of labels for Claude projects. The sheet is untidy: one row says "Interiors" and another says "interiors". He wonders whether the two will merge.

They won't. Deepak is using the Add Project Tag Value endpoint of the Claude Admin API (in beta for eligible Claude Enterprise organizations), which adds a value to a project tag key's list. A value is unique within its tag key, and matching is exact, letter case included. "Interiors" and "interiors" count as two different values, so he should settle on one spelling before importing.

The request body has a single parameter, `value`, a string of 1 to 256 characters:

```json
{"value": "Interiors"}
```

Empty cells fall below the minimum length of 1, and anything over 256 characters exceeds the maximum, so his script filters those rows out.